**Confidential client: the type for a new connector app**

Confidential client is the type of OAuth app to create in the Claude Console when a product has no support for signing in with Claude yet and wants connector sign-up (beta). Such an app needs client authentication, configured so that it accepts the connector's authorization server. That server then authenticates as the app. Example methods are a client secret and client assertions from AWS, Google Cloud or Kubernetes.